"1 chart per 200-300 words" is the density target for Task 5 of Anthropic's initiating-coverage skill. To help reach it, and to add visual storytelling, Claude may go beyond the 25 required charts by creating between 1 and 10 more, for 26-35 in all. Doing so is not required. The equity-research plugin in anthropics/financial-services labels this optional work Step 4B of Task 4, Chart Generation.